Token spending is on the mind of a platform engineer who runs a fleet of debugging agents. He considers feeding raw session recordings to a general-purpose agent and worries about how much dense data it would have to read.

Subtext, a session replay product for AI agents in the Claude marketplace, takes a different approach. It gives agents session tools that they call directly. With them an agent can open a session, jump to a moment, and inspect and compare state.

The Subtext listing claims these tools are purpose-built so that agents traverse dense session data efficiently, with fewer tokens than pointing a general agent at raw replay. That comparison is the vendor's claim. In practice, the engineer's agent reaches the session through these tool calls instead of being handed the raw recording.